A vice president of engineering notices that several developers have become far faster with AI help, yet the team as a whole feels harder to coordinate. HumanLayer identified this pattern. It found that once an engineer masters Claude Code, the productivity gains are so substantial that the real challenge becomes organizational, meaning scaling those workflows across entire teams. Dexter Horthy put it this way in Anthropic's November 2025 article on Y Combinator startups: "Once you have multiple people on your team shipping AI-written code, you have a completely different type of problem." He continued, "It's a communication, collaboration, tooling, and management problem. You have to rewire everything about how your team builds software."